Task budgets on Microsoft Foundry (hosted on Azure) are a Messages API beta that tells Claude how many tokens it has, as an advisory target, for a full agentic loop. Support there covers only Claude Opus 5.5, Claude Opus 5, Claude Opus 4.8, Claude Sonnet 5.6, Claude Sonnet 5.5 and Claude Haiku 5.5. Fable models, Mythos models, Claude Opus 5.6 and Claude Opus 4.7 are not listed for task budgets on Microsoft Foundry (hosted on Azure).